A developer at a tutoring agency is building a booking page on top of Zoom Scheduler. She wants her app to look up the record for a tutor in the scheduling product and does not know which permission to request.

The partner-built Zoom plugin for Claude, kept in the anthropics/knowledge-work-plugins repository, includes a granular OAuth scopes reference at `skills/oauth/references/granular-scopes.md`. It maps each Zoom API endpoint to its granular scopes, the permission strings an OAuth app uses for that endpoint. Under Zoom Scheduler, the "Get user" endpoint lists two:

```
scheduler:read:user
scheduler:read:user:admin
```

No `:master` variant appears for this endpoint. She should also keep it apart from "Get a user" in the Zoom User product, which has a different scope family beginning with `user:read:user`. The Scheduler lookup carries the `scheduler:` prefix.